Minutes-to-hours tasks versus days-to-weeks projects is one of five contrasts between a lone coding agent and a team of agents. The other four pair sequential bottlenecks with parallel processing, a single perspective and its blind spots with diverse views that catch issues, a context window that limits scope with distributed context capacity, and general-purpose reasoning with role-specific specialties. The lone agent handles everything in sequence in one context window. These comparisons appear in Anthropic's 2026 Agentic Coding Trends Report.